Tsukumo Labs, which converts opt-in desktop traces into reviewed specs that run as Claude-powered agents, reported a recurring obstacle in the description of its Code with Claude session. After six months of enterprise AI work in Japan, the company kept hitting one wall. The hard part, by that account, was segmentation: dividing noisy activity that crosses several applications into stable patterns. The description words the problem as "segmenting noisy, cross-app activity into stable patterns."